`thread_fingerprint_mismatch` shows up in the logs of an IT helpdesk agent written in Python. It appears when Claude refuses a follow-up step and the retry goes to another model. Nobody on the team remembers setting `thread`.

The agent runs on the SDK's tool runner, which uses a message thread by default, and that conflicts with client-side fallback (beta). A thread stays on one model. `BetaRefusalFallbackMiddleware` swaps `model` for the retry and leaves `thread` in place, so when the refused call is a continue request, one that carries on an existing thread, the retry fails with this error.

To fix it, turn off the thread in the tool runner. Direct Create a Message calls that go through the middleware should also be sent without `thread`. The conflict applies in every SDK that has the middleware.